# From Ranking to Memo: A Sequence of Events

This timeline covers what happens in the `trade-study-report` skill, part of the Claude for Manufacturing plugin, around the point where design options have been scored against weighted criteria and ranked.

**Earlier, at setup.** The plugin's `onboarding` skill may capture the plant's own trade study memo template. Whether it did so determines the memo's format later.

**Step 4: test the weights.** Claude is instructed to run the sensitivity analysis every time, with no option to skip it. The weights are varied across a plausible range. The report identifies where the winner flips, the criterion on which the decision really rests, and which options win under which weighting regimes.

**Step 5: check hard requirements.** Compliance is examined apart from scoring, and a violating option is disqualified.

**Step 6, first choice: pick the format.** The order of preference is fixed:

1. the plant's own memo template, where `onboarding` captured one
2. prior trade studies
3. a neutral structure

The format used is named. The plant's template comes first because a trade study goes into the design record and gets defended in a review.

**Step 6, the writing.** The decision memo sets out the recommendation and its reasoning, carries forward the sensitivity finding from Step 4, explains what was ruled out and why, and closes the list with the residual risks that remain in the recommended option.

**Step 7: the table.** The scored comparison table is produced in a reviewable format.